`has_more: true` on a window poll of the Compliance API Activity Feed on Claude Platform means the time range set by `created_at.gte` and `created_at.lt` might hold more than one page of activities. There are two responses. You can page inside the window by sending the response's `last_id` as `after_id` on the next request, repeating until `has_more` is `false`, or you can choose a smaller window.